**OpenTelemetry traces from Managed Agents, the Messages API, and Anthropic SDKs**

OpenTelemetry (OTel) traces on the Claude Platform let developers follow each step their agents take. The traces can come from Claude Managed Agents, from the Messages API, or from Anthropic SDKs, and they can be sent to any OTel tool rather than to one specific product. Anthropic introduced this option in public beta on October 14, 2026.